**Claude Agent SDK: how do I see cost split by model instead of one lump sum?**

Read it from the result message, the message that ends the agent loop of a `query()` call. The per-model cost field is spelled differently in each language:

| SDK | Result message type | Per-model cost field |
|---|---|---|
| TypeScript | `SDKResultMessage` | `modelUsage` |
| Python | `ResultMessage` | `model_usage` |

The assistant messages give you token counts for each step, while the breakdown by model sits on the result next to the cumulative `total_cost_usd`. The SDK's dollar figures are client-side estimates, so use the split to understand roughly where spend goes and not to bill anyone.